**Don't copy tool output into the system prompt**

Pasting a finished job's output into a `system` prompt, or into a plain user `text` block, is the wrong way to hand it to Claude. With async tools on Claude Platform, every piece of tool output counts as untrusted, whether it's a call's first result, a late result that arrives further on in the conversation, or something another tool returns while a call is still running. The place for all of it is a `tool_result` block, a practice that reduces injection risk without eliminating it.